A report on chat projects covering all of February 2026 must stop at 2026-03-01, because the Claude API's Get Chat Project Usage endpoint excludes the range's end day. That boundary is `ending_date`, a UTC YYYY-MM-DD value accepted only alongside `starting_date`. It cannot be later than today or more than 366 days past the start. Leaving it out means today, fixed when page one is served and kept for later pages. The endpoint is for Claude Enterprise organizations using a `read:analytics` key.

```
GET /v1/organizations/analytics/apps/chat/projects?starting_date=2026-02-01&ending_date=2026-03-01
```